# Glossary of Claude Managed Agents request terms

These entries apply to the HTTP API under the beta header `anthropic-beta: managed-agents-2026-04-01`. Paths are relative to `https://api.anthropic.com`.

**Agent.** The resource created by `POST /v1/agents`. It holds the model, the system prompt and the tool list, as the top-level fields `model`, `system` and `tools`.

**`agent` (session field).** The reference from a session to its agent. It can be a bare string, `"agent": "agent_abc123"`, or an object with three keys: `{"type": "agent", "id": "agent_abc123", "version": 1}`.

**`agent_with_overrides`.** A further form of the session's `agent` field. It replaces the agent's `model`, `system` or `tools` for that one session only.

**`allowed_hosts`.** An array inside `networking` that lists specific hosts to permit, for example `["api.example.com"]`.

**`config`.** The object that sits beside `name` in an environment request. For a cloud environment, its `type` is `"cloud"`, and it contains `networking`.

**Environment.** The resource created by `POST /v1/environments`, whose body has two parts, `name` and `config`.

**`environment_id`.** The session field that names the environment, such as `"env_abc123"`.

**`networking`.** The description of a cloud environment's network access, found at `config.networking`. One shape it takes is `{"type": "limited", "allow_package_managers": true, "allow_mcp_servers": true}`, optionally extended with `allowed_hosts`.

**Session.** The resource started by `POST /v1/sessions`. It refers to one agent and one environment.

Several of the environment terms appear together in this body for `POST /v1/environments`:

```json
{
  "name": "restricted-env",
  "config": {
    "type": "cloud",
    "networking": {
      "type": "limited",
      "allow_package_managers": true,
      "allow_mcp_servers": true,
      "allowed_hosts": ["api.example.com"]
    }
  }
}
```